**We already have code that reads the fallback credit token after a Claude refusal. Does it still work once we turn on Resumable Messages?**

Plan to read a different token. On a Claude API request that enables Resumable Messages (beta, header `resumption-2026-10-08`), the resumption token replaces the fallback credit token, and the credit it gives is identical. Look for it under `stop_details.resumption` in the refused response.

The token can do more than carry credit. Suppose claude-opus-5-6 gets halfway through a long report and then refuses to go on: another model might be able to take over that same turn. A takeover isn't guaranteed, so have your code check whether the resumption type is `available_on_other_model` before it builds a retry.